After moving its requests to the `code_execution_20260521` tool version, a company running a podcast analytics service sees its count of script-made tool calls drop to zero. The developer had updated the logging check to look for the new version string in each response.

The cause is a fixed label. With programmatic tool calling on the Claude API, Claude's code calls your tools from a code execution container, and each `tool_use` block carries a `caller` field that says how the call was made. Response blocks always tag that caller as `code_execution_20260120`, whichever code execution version the request declared. The check should use that string, as in this Python function that reads a block as a JSON dict:

```python
def is_programmatic(block):
    return block["caller"]["type"] == "code_execution_20260120"
```

It works for requests that declare `code_execution_20260120` and for those that declare `code_execution_20260521`.